**Decision Guide: Landing Page or Case Study?**

The `content-creation` skill in Anthropic's marketing plugin has separate templates for landing pages and case studies. What the piece is built around points to the right one.

**If the piece is built around a benefit and one action, use the landing page template.** Its order is:

- a headline giving the primary benefit in under 10 words
- a subheadline that elaborates on it
- a hero section with the primary call to action (CTA) and an image or video
- 3-4 benefit-driven value propositions
- social proof: testimonials, logos, stats or case study snippets
- objection handling through an FAQ or trust signals
- the primary CTA, repeated

**If the piece is built around one customer's outcome, use the case study template.** Title it "[Customer] achieves [result] with [product]" and add a snapshot box with customer name, industry, company size, product used and key result. Describe the challenge the customer faced, then what was implemented and how. Report quantified results with specific metrics, include a customer quote and finish with a CTA.

**If you have both,** they connect, because case study snippets are one of the listed forms of social proof on a landing page.

**If you chose a landing page, or are writing a product page,** apply the skill's web writing advice. Benefits lead and features follow. Address the reader directly as "you". Keep jargon to a minimum unless the audience expects it. Each section has to answer "so what?" from the reader's perspective. Friction should come down as well, which the skill ties to fewer form fields, clear next steps and trust signals placed near CTAs.